**I'm fetching today's Claude Code analytics while people are still coding. Do I need logic to catch repeated or skipped records between pages?**

The Claude Code Analytics API handles that. The cursor it returns in `next_page` encodes where the last record sat, which keeps paging stable when fresh data comes in. Each pagination session also holds a consistent data boundary, so as you follow the cursors you won't lose a record or receive one twice.

Two things can still look odd. Responses include only data older than 1 hour, so very recent activity won't be there yet. And one user or API key can legitimately have several records for a day, one per combination of dimension values; those aren't duplicates and should be added together.